**Client results are ready, but a web search is still pending**

One Claude API response contains two client tool calls plus a `server_tool_use` block that has no result yet, and its `stop_reason` is `tool_use`. The correct reply is a user message with exactly two `tool_result` blocks and nothing following them. Appending a note such as "summarize briefly" would obstruct the pending server tool. Provided the tool is still defined in the request, that extra content is what lies behind `was found without a corresponding ... block`.